Marisol runs IT for an architecture firm, and new hires keep asking her which model to pick and how hard it should think. She has been sending around a chat message with her recommendations, which people ignore or lose.

The firm uses Claude Desktop on third-party (3P), where Marisol's own configuration builds the model picker in the Claude and Code tabs. That configuration decides three things: which models the picker offers, which model and effort level each new conversation starts with, and which effort levels users can choose. She controls all three with the keys under **Models** in the in-app configuration window. One of them is `inferenceModels`, which lists the models on offer and makes its first entry the default model. With these keys set, her recommendations become the picker's contents and starting point.